A postdoc named Tobias maintains analysis scripts for a soil chemistry lab. His instruction file for Claude Code keeps growing, and he can't tell which lines help and which are clutter. Seeing someone else's finished file wouldn't settle it; he wants the reasoning behind the choices.

The `CLAUDE.md` files in the `claude-code/claude-md/` directory of the GitHub repository anthropics/claude-code-playground come with that reasoning. They are real files that people on the team use, and each one has commentary on three points: what the project is, which instructions earn their place, and which instructions were removed and why.

Tobias can read the project description first to judge how close it is to his own work, then compare the kept and removed instructions against his file. The entries are personal setups shared as-is, not recommendations.